**We just set up the TestDino plugin, and I'm the QA person on the team. What sort of things should I be asking Claude for with the testdino-manual-tests skill?**

The testdino-manual-tests skill names four kinds of good request:

- creating a manual test case
- updating preconditions or steps
- listing the manual cases in a suite
- creating a new manual test suite

In everyday wording, you might ask Claude to write a new manual case for a checkout page, change the preconditions on a case you already have, show every manual case in one suite, or start a new suite for a feature. Each of these concerns the manual QA cases and suites kept in TestDino. Manual execution runs fall outside the skill and should use TestDino's manual-run tools.